Bundled files in a custom Claude skill extend it past markdown instructions and documentation. Scripts are Python, JavaScript or other executable code for complex operations. Templates are pre-built files that can be customized, such as Excel templates or document templates. Resources are supporting data files, configuration or assets. A custom skill, the expertise package an organization creates for Claude, may include any of these next to its required `SKILL.md`.